A laundromat chain's assistant tells customers which dryers are free, and its developer sends every integration failure to one alert called "machine feed down". Half the alerts go to the wrong person.

Claude Managed Agents (beta) already sorts these failures. When a Model Context Protocol (MCP) server, the external tool service behind the feed, fails, the session emits a `session.error` event with one of two error types:

- `mcp_authentication_failed_error`: the server rejected the credential from the attached vault (the registered credential collection), it required authentication when no matching credential was configured, or an OAuth token refresh failed.
- `mcp_connection_failed_error`: the server could not be reached because of a network error, a timeout or a non-authentication HTTP failure, or the organization turned off the MCP connector in the Claude Console.

He can route the first type to whoever manages credentials, and the second to whoever watches the vendor and the Console setting.